**Task decomposition as a cost lever on the Claude API**

Model routing means sending different work to different models. Task decomposition is one form of it: an agent's job is divided into pieces, and each piece goes to the cheapest model able to do it. Planning and judgment tend to warrant a larger model, while execution is often mechanical enough for Haiku.

The Claude Cookbook guide "Cost Optimization on the Claude API" (August 9, 2026) applies the pattern to an auto insurance claims agent written with Anthropic's Python SDK. It has two layers.

*Fact gathering.* Five Haiku subagents each run their own tool loop on one narrow task, holding only the tools that task calls for:

| Task | Tools |
|---|---|
| Loss details | `get_claim` |
| Policy and exclusions | `get_policy` |
| Watch-list status and prior claims | `get_claim`, `get_customer_history` |
| Fraud record | `check_fraud_signals` |
| Estimate and payout | `lookup_repair_estimate`, `calculate_payout` |

*Decision.* A single Sonnet call, the orchestrator, picks the outcome. Its context is deliberately short. The underwriting manual is absent; the system prompt is a rule card condensed from it, and the user message holds the claim summary plus the subagents' findings. The orchestrator can call only terminal tools, meaning the final actions such as `approve_claim`, `route_to_supervisor` and `refer_to_siu`, and the rule card instructs it to take exactly one action through them.

In the guide's saved run, this arrangement cost about $0.0188 per task, or about $188 per 10,000 tasks, roughly 90% under the Opus baseline. It used 120 requests for the ten-claim eval. Accuracy fell short of a single model reading the full manual: both trials scored 9/10, clearing every escalation case while wrongly denying the same routine claim.